An amateur astronomy club built an observing-log assistant with 1,300 tokens of standing instructions. Testing it across models, the developer found the instructions reused on Claude Mythos 5.1 but never on Claude Mythos Preview, despite identical requests.

The difference comes from the minimum prompt length in Claude prompt caching, the feature that lets a request marked with `cache_control` resume from a stored prefix. Claude Fable 5.2, Claude Fable 5.1 and Claude Fable 5 cache prompts of 512 tokens or more, and so do Claude Mythos 5.2, Claude Mythos 5.1 and Claude Mythos 5. Claude Mythos Preview has a higher floor of 2,048 tokens.

At 1,300 tokens, the prompt is cacheable on all six of those Fable and Mythos versions but not on Mythos Preview, where the API handles it uncached without raising an error. Both `cache_creation_input_tokens` and `cache_read_input_tokens` read 0 in that case.